Alice is writing her first file rules for Claude Code. She needs to refer to a folder elsewhere on disk, PDFs in her home directory, TypeScript in her project, and environment files where she is working, and she isn't sure how to spell each location.

For Claude's file tools, `Read` and `Edit` rules use gitignore pattern syntax, and the prefix decides where the path starts:

| Pattern | Starts from | Example |
| - | - | - |
| `//path` | filesystem root | `Read(//Users/alice/secrets/**)` |
| `~/path` | home directory | `Read(~/Documents/*.pdf)` |
| `/path` | the settings source | `Edit(/src/**/*.ts)` |
| `path` or `./path` | current directory | `Read(*.env)` |

The settings source is the place that defines the rule. In project settings, `Edit(/src/**/*.ts)` means `<primary working directory>/src/**/*.ts`. Alice should note that one leading slash is not absolute; only two slashes reach the filesystem root.